**Email matches, `email_verified` is missing, but there's a valid session cookie for that very account. Surely that counts as proof?**

It doesn't. In Sign in with Claude (beta), when the ID token brings a new `sub` claim, its email address belongs to an existing account, and `email_verified` is absent, the user has to log in to that account once to show that it's theirs. The requirement stands even if the browser already has a session for the account.

Check which account they log in to as well. If it's a different one, make no link. More broadly, a logged-in browser is never, taken alone, grounds for writing the `sub` to an account.